`Plugin archive integrity check failed` tells a Claude Code plugin publisher that the zip at the entry's URL doesn't match the `sha256` pin in the marketplace entry. First confirm that the URL serves the file you intended. Then recompute the digest and put it in the entry's `sha256` value.

```shell
shasum -a 256 my-plugin.zip
```

In PowerShell, use:

```powershell
Get-FileHash -Algorithm SHA256 my-plugin.zip
```